A substitute engineer is covering a ski resort's lift-report agent for two weeks and has been asked to review its security settings from a spare desktop that nobody has updated lately.

The review tool for Claude Managed Agents (beta) is a subcommand of the `claude-api` skill bundled with Claude Code, and two things must be ready before it runs. First, Claude Code has to be a current version:

```bash
claude update
```

Second, the `ant` CLI must be set up for the workspace that holds this agent, because the skill reads the agent through that CLI. The CLI quickstart shows the setup.

Then he invokes the check, which compares the agent's settings with the guide "Secure your Managed Agents deployment":

```text
/claude-api managed-agents-secure
```

It also needs the agent's ID. He can type it after the subcommand, or leave it off and supply it when the skill asks.